A plant manager hears that the morning numbers came from exported files instead of live data from the ERP system. Impatient, he types to Claude: "did you try connecting it?"

Under the Claude for Manufacturing plugin, that question has one answer: no, followed by the steps for the person who can connect it. The plugin's `known-systems.md` reference states that "Connector auth is always owner-initiated," which means the sign-in to an outside system is started by its owner. The plugin never attempts a connection on anyone's behalf.

The steps come word for word from the reference's setup table for Microsoft 365, Oracle NetSuite, Infor M3 and Autodesk Fusion. If the manager's ERP is Oracle NetSuite, for example, the step is to enable the Oracle NetSuite connector in Claude's connector settings, and he or the appropriate owner carries it out.